`voyage-2` and `voyage-code-2` are the two embedding models that Voyage AI recommends, as listed in the Claude Cookbooks embeddings guide. For `voyage-2` the context length is 4000 and the embedding dimension, the count of floating-point numbers in each output vector, is 1024. For `voyage-code-2` both figures are larger: a context length of 16000 and an embedding dimension of 1536.